`mention_only` is a Claude Tag reply mode, shown as **Only when @-mentioned** in claude.ai and set through `reply_mode` in the Claude Tag API (beta, Claude Enterprise organizations only).

```json
{"type": "mention_only"}
```

Claude replies when a person @-mentions it, with two exceptions. It can reply with no mention in a thread that it's already part of. In a code channel, one started from another channel, it also replies to a person's messages with no mention.